**Getting data in an exact shape without asking for JSON**

Claude on Amazon Bedrock can return data in a precise structure even when the prompt never requests a JSON-formatted answer. The desired structure is written as the input parameters of a tool. To pull a balance and a list of insights from a financial statement, for instance, the tool takes an integer `balance` and an array `key_insights`. Claude fills those parameters with what it extracted and "calls" the tool with them. Carrying data in tool call arguments this way is the core of tool-based structured output.